**We govern email in Mimecast. Will Claude chats need a separate console?**

*Our reviewers already handle email and collaboration data in Mimecast, and I'd hate to train them on another tool now that we've rolled out Claude Enterprise.*

They can stay where they are. Mimecast's Governance, Compliance & Insights (GCI) platform integrates with the Claude Compliance API, which lets security and compliance platforms monitor Claude activity. The integration brings Claude Enterprise conversations into the unified governance and compliance experience you already use for email and collaboration data, and it requires no new interfaces or workflows. To start, your organization's Primary Owner enables the Compliance API under Organization settings > API; only that role can do so. After that, create an access key and follow the Mimecast setup guide.